**Am I right that quote-build blocks if `field_sources` is missing from the intake form?**

Yes, that is correct. In Anthropic's Claude for Manufacturing plugin, the quote-build skill tells Claude to block when `field_sources` is absent from the intake form, the record that `customer-inquiry-intake` produces for a customer's request. That field carries provenance, meaning where the values on the form came from. The skill gives its reason directly: without provenance the estimator cannot verify a number against the customer's package, and a quote built on an unsourced field is one that no one can defend.